The Join Meeting Pattern, an example for the Electron Meeting SDK in the partner-built Zoom plugin of Anthropic's knowledge-work-plugins repository, includes an operational check about participant roles. It says to "Normalize role-specific fields for attendee vs host start flows." The check distinguishes two paths, the attendee flow and the host start flow, and it asks the app to normalize the fields that are specific to each role.